Before handing a credential to an internal operations bot, the developer at a hotel-booking service wants a full list of what it could touch. The credential is a Console Admin API key.

Such a key manages the Claude Console organization it was created in. It has no scopes to choose, so the bot couldn't be narrowed to one task and could call all of these:

- the Admin API, for members, invites, workspaces, and Developer API keys
- the Usage and Cost Analytics API and the legacy Usage and Cost API
- the Rate Limits API
- the Claude Code Analytics API
- the Compliance API Activity Feed, only if the Compliance API was enabled before the key was created
- the Safety Cases API, if it was available when the key was created

By default, sensitive actions such as inviting members need a token with the `org:admin` scope instead. The key can't call Claude.